# Questions about push credentials in a `post-session` hook

These answers concern Claude Code self-hosted environments, in public beta on Team and Enterprise plans, where a runner on your infrastructure executes cloud sessions. The `post-session` hook is a script the runner starts after Claude Code exits, often to push leftover work to a branch.

**Which credentials does the hook's `git push` use?**
Only those available in the hook's own environment on the runner host. If you follow the no-credentials-in-the-image posture, that set is empty. It is also empty when the runner's built-in clone goes through the Anthropic git proxy under that posture.

**How does the hook authenticate, then?**
It mints a short-lived push credential just before pushing. The hook receives the session token in `CLAUDE_CODE_SESSION_ACCESS_TOKEN`. Verify that token and exchange it with a token service you run. If the deployment sits behind a self-hosted Agent Proxy, the runner must register directly for the exchange to work.

**How much access should the minted credential carry?**
No more than the intended push requires. Regard any credential a hook passes to git as something the session can obtain.

**Why would a session be able to reach it?**
Git inside the hook reads configuration files that sessions can write. Runners on v2.1.280 or later fix a number of settings, yet everything else still comes from those files, including credential helpers, filter drivers and `url.*.insteadOf` rewrites. A credential helper or filter driver listed in one of them is launched as a program with the hook's privileges.

**Does passing the full remote URL on the command line guarantee the destination?**
No. Configuration in session-writable files can still change where a push from the hook lands, whichever remote name or URL the command specifies.